Month-end at a seafood exporter used to mean guessing how much Claude work belonged to each sales desk. The company is on Claude Enterprise and now labels its claude.ai projects with a `cost_code` project tag. Its developer wants November in one request.

The Usage and Cost Analytics API provides a cost report grouped by project and project tag, in beta (header `analytics-usage-cost-2026-08-24`) and for Claude Enterprise only. In the Python SDK:

```python
client = anthropic.Anthropic()

rows = client.beta.organization.analytics.cost.list(
    starting_at="2026-11-01T00:00:00Z",
    ending_at="2026-12-01T00:00:00Z",
    group_by=["claude_project_id", "tags.claude_project[cost_code]"],
    limit=1000,
)
```

The client reads its credential from the `ANTHROPIC_API_KEY` environment variable, which should hold an Analytics API key with the `read:analytics` scope. The range from November 1 to December 1 covers November. Reporting on another month means changing both `starting_at` and `ending_at`.